**Show me a before and after, please. Python, thinking off, effort high, going to Claude Sonnet 5.6.**

Here is the starting point on Claude Sonnet 5:

```python
client.messages.create(
    model="claude-sonnet-5",
    max_tokens=4096,
    thinking={"type": "disabled"},
    output_config={"effort": "high"},
    messages=[{"role": "user", "content": "..."}],
)
```

On `claude-sonnet-5-5`, the equivalent call has `thinking={"type": "between_tools"}`. Either version becomes:

```python
client.messages.create(
    model="claude-sonnet-5-6",
    max_tokens=20000,
    thinking={"type": "adaptive"},
    output_config={"effort": "low"},
    messages=[{"role": "user", "content": "..."}],
)
```

Four values differ. The model ID is new. The thinking type becomes `adaptive`, since Claude Sonnet 5.6 answers both off settings with a 400 error. Effort, which controls how much the model thinks, falls from `high` to `low` to minimize thinking. And `max_tokens` grows from 4096 to 20000, because thinking uses output tokens.